Reviewing a teammate's pull request, Zanele sees code that reads a session's stored overview, updates it, and writes it back with nothing guarding the sequence. She wonders what happens if two writes overlap.

Her concern is valid. The code sits in the `append` method of a Claude Agent SDK `SessionStore`, the adapter that mirrors transcripts to your own backend. A store that implements `listSessionSummaries` maintains a summary sidecar there, updating it with `foldSessionSummary` (`fold_session_summary` in Python) on each main-transcript batch. Concurrent `append` calls for the same session can race on that sidecar.

The adapter must serialize the whole read-fold-write sequence, using a transaction, a compare-and-swap, or a per-session lock. The fold itself is pure, so the hazard lies in the surrounding read and write. Because the team stores sessions in a database, Zanele asks for the three steps to be wrapped in one transaction.